**Catching gateway misconfiguration at startup in Claude Code**

An empty group entry or a badly formed domain in the gateway configuration used to match no one, or grant admin access, without any warning. Since Claude Code 2.1.232, boot fails instead when `managed.policies[].match.groups` or `admin.admin_groups` has an empty entry, or when an `email_domain` value is empty or includes `@`, whitespace or commas. Boot likewise fails on unknown or invalid Desktop keys, which are checked against Desktop's own schema. That check applies to the `desktop:` overlay, which grew from 11 hand-listed keys to all released Desktop settings.